**Q: I'm planning a Docker Compose deployment of an MCP tunnel for Claude Enterprise. What are my choices for the proxy's TLS certificate?**

There are three paths:

- **Setup token:** the stack's setup component creates the certificate authority (CA) and the proxy's server certificate. It adds the CA to the tunnel with an Owner's setup token through the tunnel certificate API, which is in beta.
- **Your own CA:** you create the CA, and setup reads it from `data/own-ca`.
- **Your own server certificate:** you issue the certificate, and no setup component runs.

If you pick either of the last two paths and the tunnel already has a setup token, revoke that token and check the tunnel's CAs before you do anything else.